Planning a move off an older Opus model starts with identifying which platform runs the workload. On Claude Models on Google Cloud (Google managed) and on Amazon Bedrock, the platform decides its own schedule for retiring models. On platforms that Anthropic operates, the Claude API among them, two older Opus models carry different statuses. The deprecated one is Claude Opus 4.5, and the one that has been retired is Claude Opus 4.1.